**Q: I'm new to the claude-tag-oncall plugin. What is references/checklists.md for, and when is Claude supposed to use it?**

It's the reference file of investigation checklists for the `incident-investigate` skill, part of the claude-tag-oncall plugin in Anthropic's claude-tag-plugins GitHub repository. Two of its lists deal with checking numbers. "Is it real?" covers the ways a healthy system can produce a scary graph, which should be ruled out before an alert is treated as an outage. "Common measurement traps" covers the ways a number can mislead about impact, timing or cause. The trigger for using them is a surprising number: Claude is told to run through the relevant list whenever one turns up, and to do so before posting that number as a finding.